Answering a question, retrieving information and acting on a request can all happen inside one support conversation, yet each is a separate task for Claude. A team that wants to prompt and evaluate Claude on all of them has to identify them first. Anthropic's guide to building a Claude customer support agent handles this with a step that precedes any building: break the ideal customer interaction into unique tasks.